A weather-briefing generator for sailing clubs runs on Compute Engine, and Anthropic currently recognizes it by a single long number. The maintainer would like the readable account address checked too, so that a token has to agree on both before it gets through.

Anthropic's Workload Identity Federation (WIF) supports this in the federation rule, which lists what a Google identity token must contain to be exchanged for a Claude API access token. Put `claims.email` alongside `claims.sub`:

```json
"claims": {
  "sub": "104892101234567890123",
  "email": "inference-worker@my-project.iam.gserviceaccount.com"
}
```

Now the stable numeric ID and the service account address must both match. The token needs to carry `email` for this to work, so the instance should add `format=full` to its metadata server request. A missing `email` claim is the most common Google Cloud-side cause of a failed exchange, which shows up as a `401` `authentication_error`.